When updating the `build-mcp-server` skill, the first things to check are the claims that depend on a particular package, product or spec version. The mcp-server-dev plugin in Anthropic's claude-plugins-official repository keeps all of them together: six entries, each marked as last verified in 2026-03 and each noting the files that state it. That list is the reference file `versions.md`, at `plugins/mcp-server-dev/skills/build-mcp-server/references/versions.md`.